Priya runs finance operations at a logistics company that uses the Claude API. A colleague sent her the ID of one spending cap and asked her to confirm how it is set up, and she wants that single record and nothing else.

The Get Spend Limit endpoint, part of the Claude API's beta organization API, covers this case. It retrieves one spend limit by its ID:

```
GET /v1/organizations/spend_limits/{spend_limit_id}
```

She replaces `{spend_limit_id}` with the ID from her colleague and sends the request to `https://api.anthropic.com`. What comes back is a `BetaSpendLimit` object, which describes a configured cap on metered spend for one scope and period.